"Turn it on now, and we'll sort out whether they qualify after onboarding," a sales lead tells the engineer behind a video-scriptwriting assistant. A studio has just signed, and the assistant, built on Claude, is classified as a promptable offering.

That sequence doesn't meet the requirements for Enterprise Frontier Safeguards (EFS) on Claude Platform. A promptable offering can serve only eligible end customers with EFS, where an end customer is a customer of the company making the offering. Timing is part of the rule: the studio has to be eligible when the company first serves it.

The engineer therefore puts the eligibility check ahead of the studio's first EFS request. If the studio isn't eligible, the assistant can still serve it with standard data retention and human review.